Two customers license the same real-estate listing writer, and each runs it in their own Vertex project. The tool edits earlier turns and never sets `prefix_mismatch_behavior`. The vendor wants to predict who will see failures.

The failure in question is preserved thinking's 400, raised by the prefix check when the conversation before a replayed `thinking` block has changed. Except on Claude Opus 5.6, Claude Sonnet 5.6, Claude Fable 5.2, Claude Mythos 5.2 and Claude Mythos 5.1, a request with the field unset might or might not get it.

For the other models, Bedrock and Vertex add a date rule. The 400 applies to accounts and projects that first used Claude there on or after August 31, 2026. Earlier ones might or might not get it, so an older project is not safe. The vendor should fix the edits or set the field explicitly.